**I need a kill switch for dynamic workflows. Does one exist, and does it stick?**

There is an off setting at the agent level. In Claude Managed Agents (beta), call `agents.update()` with the `workflows` member of the `multiagent` block disabled:

```json
{
  "type": "multiagent_20261001",
  "workflows": {"type": "disabled"}
}
```

It sticks: workflows remain off for that agent until a later update turns them on again. It isn't a kill switch for work in progress, though. Each session copies the setting at the moment it's created, so sessions that existed before your update are unchanged, and only sessions created afterward pick up the disabled setting. Avoid `workflows: null` for this job, because `null` restores the default, and the default for `workflows` is enabled.